The effort parameter sets how many tokens Claude spends on a response, trading thoroughness against token efficiency. In the Messages API on Amazon Bedrock, it is set as `output_config.effort` on the request and is available for eleven models: Claude Fable 5.1, Claude Mythos 5.1, Claude Fable 5, Claude Mythos 5, Claude Opus 5.5, Claude Opus 5, Claude Opus 4.8, Claude Opus 4.7, Claude Sonnet 5.5, Claude Sonnet 5 and Claude Haiku 5.5. Amazon Bedrock (bedrock-runtime) is a separate platform entry with its own model list.